Soil tests ordered through a landscaping contractor's assistant take a while, so Bram drafted a tool handler that first reports "still running" to the model and later sends the lab numbers. He had read about that pattern for the Messages API, but his assistant runs on Claude Managed Agents.

The two products each have a feature named async tools, and they work differently. In the Messages API, the developer's code tells the model that a call is still running and sends its result later. In Claude Managed Agents, the server tells the model, and each call gets at most one result. Bram should delete the interim message and send only the lab numbers.

To let the agent keep working in the meantime, he creates the session with the Python SDK like this, on a supported model and platform:

```python
session = client.beta.sessions.create(
    agent=AGENT_ID,
    environment_id=ENVIRONMENT_ID,
    async_tools={"type": "enabled"},
)
```